The `tunnel-client` service of the second Compose project starts in step 3 of a no-gap change to a Claude Enterprise MCP tunnel on Docker Compose, after the new proxy is listening:

```bash
docker compose -p "${NEW:?}" up -d && sleep 5 && docker compose -p "$NEW" logs tunnel-client
```

`NEW` holds the second project's name. As soon as this client connects, both the old and the new project are able to take a member's call. Proceed only when the log has `relay authenticated` and lacks any `at capacity` line.